While setting up a usage report for an architecture firm, a developer pastes a freshly created key into a secrets manager, and the paste drops the last few characters. Every call to the Claude Compliance API then returns 401 with type `authentication_error` and this message:

```text
API key is invalid.
```

The message means that the value sent does not match a usable key, for example because it was truncated or altered when it was stored. It applies to a Compliance Access Key (`sk-ant-api01-...`) or an Admin API key (`sk-ant-admin01-...`).

To fix it, compare the value the client sends with the secret stored when the key was created. The full secret is shown only once, so it cannot be viewed again to repair a bad copy. Because the firm's stored copy is itself incomplete, the developer has to create a new key and resend the request with it.